**When VS Code features arrived in Claude Code**

Forking a session and rewinding it became available to every VS Code user of Claude Code in 2.1.19. Browsing and resuming remote Claude sessions from the Sessions dialog, an ability for OAuth users, dates to 2.1.16, as does native plugin management. Checking current plan usage in VS Code with the `/usage` command goes back to 2.1.14. The trust warning shown on plugin installation and the install count in plugin listings both came with Claude Code 2.1.10.